**Q: My understanding is that `rfq-to-quote` in Claude for Manufacturing mostly orchestrates other skills rather than doing everything itself. Correct?**

Correct, and it runs the design step itself. `rfq-to-quote` is Chain 1 of the plugin, a twelve-step chain in this order:

`customer-inquiry-intake` → `data-consolidate` → design step → `quote-build`

Steps 1 to 5 are `customer-inquiry-intake`. Step 6 is `data-consolidate`, including its backflush check. Step 7, the design step, is run by `rfq-to-quote` directly. Steps 9 to 11 are `quote-build`, used with its reference file `../quote-build/reference/hours-ladder.md`, and they end in that skill's two delimited documents.